**Q: My understanding is that `interest_rate_curve` in the LSEG plugin returns just par rates in a single step. Correct?**

That is mistaken on both points. The `interest_rate_curve` tool, served by LSEG's LFA MCP Server and used by the LSEG Financial Analytics Plugin, provides government yield curves through a two-phase process. The first phase lists the curves that are available, and the second calculates the curve points. Par rates are only part of the output: the tool returns par and zero rates, discount factors and forward rates.